**Ruby client here. I want to filter my session's threads down to those a specific workflow run spawned. Which field do I compare?**

Compare `workflow_run_id`. In Claude Managed Agents (beta), a thread created by a workflow run (an execution of a multi-agent program your agent wrote) holds that run's `wrun_…` ID in this field. The `session.thread_created` event that announces the thread holds the same ID, so you can also group threads as they appear on the stream.

Threads that belong to no run, and their creation events, have the field empty, which Ruby shows as `nil`. The equivalents elsewhere are `null` in JSON, `None` in Python and Rust, `Optional.empty()` in Java, and `""` in Go.